Halima is migrating a large legacy codebase in one very long session. The conversation is approaching a million tokens, and she wonders when it will be condensed. On an earlier job, a rescue attempt on a huge conversation gave up after ten minutes.

Claude Code 2.1.260 improved auto-compact, the automatic compaction of a session's context, for 1M-context models. Two things changed in that release:

- Opus and Fable sessions compact shortly before the 1M-token limit.
- Recovery compaction on very large contexts no longer times out at 10 minutes.

If Halima runs an Opus or Fable session on a 1M-context model, she can expect compaction close to the limit. The 10-minute timeout that ended her earlier recovery no longer applies as of 2.1.260.